An airline's fuel buyer has three different needs on a volatile day. She wants a considered forecast for planning, a quick read on why prices are moving this afternoon, and hard numbers to put in a chart.

The Energy Aspects connector for Claude draws on three content types, and each matches one of her needs. For planning, there are in-depth research publications, which contain analysis and forecasts. For the afternoon's move, there are EA Live posts, which carry intraday market commentary from analysts, meaning commentary issued during the day. For the chart, there is a library of quantitative timeseries, which are numerical data tracked over time, and prices are among the subjects they cover. The connector is listed in the Claude marketplace as the Energy Aspects plugin, and its material spans oil, gas, power, and related markets.